The **Token issuer** selector appears in the Claude Console's **Connect workload** wizard, under the **Microsoft Entra** tile, and picks the token version for the Entra issuer being registered for Workload Identity Federation with the Claude API. Its default is v1, which is there for tenants whose existing app registrations emit v1.0 tokens. When the audience app registration issues v2.0 tokens, switch the selector to **v2.0 (login.microsoftonline.com)**. A decoded token's `ver` claim shows which version the workload receives.